Long debugging exchanges take up context window space, while the instructions you gave at the start of the session are often worth keeping word for word. Claude Code lets you shrink only the later part: the messages before your chosen point are left alone, and the rest become a summary. This is one of the uses of checkpointing, Claude Code's feature for tracking, rewinding and summarizing edits and conversation. To do it, run `/rewind`, select the midpoint prompt, and choose **Summarize from here**.